**Worked example: rebuilding a Claude practice exam at Syracuse University**

Jeff Rubin, Syracuse University's Chief Digital Officer, also teaches a class of a couple hundred students. His largest goal with Claude, he told Anthropic in a customer Q&A, is to fundamentally change pedagogy, meaning how teachers teach and students learn. He believes the routine of lecture, notes and assessment has gone unchanged for more than a hundred years and cannot be individualized, in a class of 200 or of 15, and that AI will let professors individualize it. His practice exam tested the idea. He did not name the Claude model involved.

1. **First design.** Rubin built a Claude-based practice exam of 20 multiple-choice questions.
2. **Result.** Scores barely moved, by his estimate "maybe a point above average."
3. **Diagnosis.** Experts at Syracuse's School of Education told him that multiple choice wasn't testing recall. Students were clicking through answers without really engaging with the material.
4. **Second design.** He used Claude to redesign the exam so that students see a term and type a definition. Claude grades each response against words Rubin actually said in class, then tells the student what was right and where the answer could be stronger.
5. **Result.** Rubin reported real exam scores 12 points higher than they had ever been.

"The problem wasn't the tool. It was how I was using it," he said.

Consulting specialists also shaped his wider outlook. Rubin said conversations with psychologists, education PhDs and people who have studied cognitive behavior showed his team a real opportunity in AI. He acknowledges real risks that call for guidelines and guardrails, and argues that institutions can ignore AI or prepare students and faculty for what he calls a life skill, not just a career skill.